# Code review: a streamed `write_file` tool in the Anthropic Python SDK

The change under review streams a Claude API turn on `claude-opus-5-6`. Its `write_file` tool sets `"eager_input_streaming": True`, so the input arrives while it is generated. `run_tools` is the application's own function, and it writes the model's `contents` straight to the model's `path`.

```python
with client.messages.stream(
    model="claude-opus-5-6",
    max_tokens=64000,
    tools=tools,
    messages=messages,
) as stream:
    for event in stream:
        if event.type == "text":
            print(event.text, end="", flush=True)
    try:
        response = stream.get_final_message()
    except ValueError:
        response = None

if response is not None:
    run_tools(response)
```

**1. The guard is in the wrong place.** For tool JSON that it cannot parse at all, the SDK raises `ValueError` from the stream iterator. Here that is the `for event in stream` line, which sits outside the `try`. Wrap the entire `with` block.

**2. Truncation goes unchecked.** A cut-off tool input raises nothing. The SDK's tolerant parser returns a partial object, so test `response.stop_reason == "max_tokens"` before calling `run_tools`.

**3. Nothing validates the input.** Under eager streaming the server no longer does it. Malformed JSON may be parsed into an object that is silently missing its tail, and no exception reports that. Check the parsed input against the tool's schema before execution.

**4. The path is trusted.** Passing the schema check shows only that `path` is a string. The value is still model output and therefore untrusted. Confine it to a project root, and refuse the write when it points elsewhere.